**Where a self-hosted tool call gets its directory and path rules**

Tool calls that run in a self-hosted sandbox for Claude Managed Agents (beta) need a working directory and a policy for paths, and the session's skills have to be downloaded to the sandbox. In the SDK helpers for Python, TypeScript and Go, one object defines the directory and the policy and is also able to fetch those skills. That object, the execution context in which tool calls run, is `AgentToolContext`.